**Q: I assumed `message_start` always echoes the model I asked for, and that a switch shows up later in the stream. Wrong?**

Yes, wrong. With the Claude API's server-side fallback (beta), sticky routing can send a conversation's later request straight to the fallback model that answered before. That routing applies before the stream opens, so `message_start` already names the fallback model. Such a turn has no `fallback` block, and `usage.iterations` shows a `fallback_message` entry with none for the requested model.

The settings that apply to this turn are those of the fallback model's entry in `fallbacks`. A refusal before any output also makes `message_start` name the fallback model, while after a refusal partway through it names the requested one.